`srt-win status`, a command of Anthropic Sandbox Runtime (srt) on Windows (alpha), reports the machine's loopback mode as `wfp.allow_loopback`. When loopback is open, meaning sandboxed commands can reach services on `localhost`, the output adds a `loopback_notice`. Two other checks, the fence probe and the dependency check, say so in their warnings as well, under the identifier `WINDOWS_ALLOW_LOOPBACK_EFFECT`.